Marcus likes to keep his personal configuration in a dotfiles repository. He plans to add the whole `~/.claude` folder so his Claude Code setup is versioned, then notices it contains far more than the few files he wrote.

That folder serves two purposes. It holds configuration that applies to him in every project on the machine, such as `CLAUDE.md`, `settings.json`, `keybindings.json`, `rules/`, `skills/`, and `agents/`. It also holds data Claude Code writes as he works: transcripts, prompt history, file snapshots, caches, and logs.

Adding the entire directory would pull that application data into the repository along with his settings. If Marcus wants only his setup, he should pick out the configuration files he authors and leave the generated data behind. On Windows, the same directory is `%USERPROFILE%\.claude`.